**Which MCP event delivery mode needs a subscribe call**

A client that polls with `events/poll` or opens a stream with `events/stream` makes no separate subscription request under the Model Context Protocol Events extension (SEP-3415, Final, created 2026-10-05). Webhooks are different: the MCP server sends HTTP POSTs to a callback URL, so it must be told that destination first. The request that registers it, needed for webhook delivery alone, is `events/subscribe`.